`Enter a value:` is the prompt where you approve or decline the first `terraform apply` of `customer-bucket-setup-gcs.tf`, the Google Cloud setup file for Enterprise Frontier Safeguards (beta) customer-owned storage. Type `yes` only when the plan reads:

```text
Plan: 42 to add, 0 to change, 0 to destroy.
```

Any other plan gets a `no`. Then download the file again over the old copy and repeat `terraform init` and `terraform apply`. A plan that still doesn't match is a matter for your Anthropic account team.